**Q: I started `ant beta:sessions:events stream` and got a blank terminal. Is it broken, or is it safe to send my message now?**

Silence is normal. The Anthropic CLI prints nothing when the event stream of a Claude Managed Agents session connects, so a blank screen doesn't tell you whether the connection is up yet. That matters in scripts: the stream carries only events emitted after it opens, and a message sent right after launching the command can beat the connection, so an early event can still be missed. The interactive loop handles this with a short pause between the two commands:

```sh
exec {stream}< <(ant beta:sessions:events stream --session-id "$SID" --format jsonl)
sleep 1   # let the stream connect
ant beta:sessions:events send --session-id "$SID" \
  --event '{type: user.message, content: [{type: text, text: "List the open TODOs"}]}'
```